**I'm about to be out for two weeks and don't want my Monday digest from Claude Tag piling up. There's also an old Friday status post we no longer need at all. How do I handle each?**

Both are routines, the scheduled tasks that Claude runs in a Claude Tag channel, and you manage them by telling Claude what you want. To change or pause one, describe the change, such as "pause the Monday digest until I say I'm back." To end one, name it, such as "stop the Friday status." A pause fits your time away, and a stop fits the post you no longer need. Anyone in the channel can make these requests.